Site managers at a construction firm sometimes start a materials-estimate job for the wrong building. The Python developer behind the tool wants a cancel button and a backlog readout, and has so far been restarting servers by hand.

The agent runs in a Claude Managed Agents self-hosted environment, where a worker on the firm's infrastructure claims work items from a queue. The SDK's beta methods under `client.beta.environments.work.*` monitor and control that queue:

```python
client = anthropic.Anthropic()

stats = client.beta.environments.work.stats(environment_id)
work = client.beta.environments.work.stop(work_id, environment_id=environment_id)
print(work.state)
```

`stats` returns queue statistics. `stop` stops one work item and returns `work.state`. Both authenticate with `x-api-key`, not the environment key. This code belongs in the firm's web backend or another place outside the worker host, so that the organization-scoped key isn't exposed to the agent's tool calls.